**Who can add sandboxes to the operator's Daytona bill**

An operator who deploys the Daytona demo from anthropics/claude-quickstarts pays Daytona for the sandboxes it starts. The demo's README warns that a sandbox on that bill goes to any person able to create a session in the workspace using the self-hosted environment's `environment_id`. The principle it gives for this is that the environment is the unit of trust.